**Q: As I understand the plugin-dev "atomic operation" pattern, the command stages everything in a temp directory and only moves it into place if things went well. Correct?**

Correct. In the marketplace-considerations reference of the plugin-dev plugin's command-development skill, an atomic Claude Code slash command either fully succeeds or fully fails. It creates a temporary workspace with `mktemp -d` and makes its changes there. If `$?` equals 0, the files move to `./target/`. Any other result triggers a rollback that deletes the workspace, so nothing is applied and a retry is safe.

```markdown
TEMP_DIR=$(mktemp -d)

Performing changes in isolated environment...
[Make changes in $TEMP_DIR]

if [ $? -eq 0 ]; then
  ✓ Changes validated

  Applying changes atomically...
  mv $TEMP_DIR/* ./target/

  ✓ Operation complete
else
  ❌ Changes failed validation

  Rolling back...
  rm -rf $TEMP_DIR

  No changes applied. Safe to retry.
fi
```